**What a tampered discovery document affects**

If a Model Context Protocol (MCP) server's pre-connection metadata is compromised, for instance in a man-in-the-middle (MITM) attack, the harm falls mainly on discoverability and less on security. The document is only advisory, and a client checks what it claims against the live metadata obtained at runtime. HTTPS with certificate validation is still the recommended way to deliver it, at SHOULD level. Both points concern MCP Server Cards and come from SEP-2127, a proposal created on 2026-01-21 whose Final text is preserved as history.